One-hour prompt caching won Anthropic's measurements when turns were 45 minutes apart. Costs per 5-issue triage session, in USD:

| Model | 5-minute cache | 1-hour cache | Keep-alive |
| --- | --- | --- | --- |
| Claude Fable 5.1 | $1.68 | $0.59 | $0.71 |
| Claude Fable 5.2 | $1.43 | $0.53 | $0.65 |

Keep-alive is the 5-minute cache refreshed by `max_tokens: 0` requests on the unchanged prefix. Its figures leave out sessions that lost keep-alive requests.